# Code review: a multi-command `ant` job that manages WIF resources

The pull request adds a GitHub Actions job that manages Workload Identity Federation (WIF) resources through the Claude Admin API. It authenticates with an `org:admin` federation rule that is enabled for all workspaces, and it runs several `ant` CLI commands after this setup:

```bash
export ANTHROPIC_FEDERATION_RULE_ID=fdrl_...
export ANTHROPIC_ORGANIZATION_ID=00000000-0000-0000-0000-000000000000
export ANTHROPIC_SERVICE_ACCOUNT_ID=svac_...
export ANTHROPIC_IDENTITY_TOKEN_FILE=/path/to/jwt
export ANTHROPIC_WORKSPACE_ID=...
unset ANTHROPIC_API_KEY ANTHROPIC_AUTH_TOKEN
```

**Approved: no hand-written exchange.** The CLI, like the SDK, trades the identity token for an access token on its first request. It reads the identity token again and repeats the trade before the access token expires. Only a curl workload has to exchange the JWT itself and send the result in the `authorization: Bearer` header.

**Blocking: the second command will be rejected.** The CLI does read these variables, but with variables each command performs a new exchange. GitHub Actions tokens include a `jti` claim, and by default Anthropic accepts such a token a single time. Moving to `--federation-rule`, `--organization-id`, `--service-account-id` and `--identity-token-file` is valid CLI usage, yet those flags also exchange on every command. Use a federation profile, which caches the access token from one command to the next.

**Blocking: the workspace ID does not reach the exchange.** A workspace ID is needed here because the rule is enabled for all workspaces, and the same holds for any rule enabled for more than one. The SDK would use the exported `ANTHROPIC_WORKSPACE_ID`, but the CLI passes it into the exchange only by way of a federation profile. Adding `--workspace-id` is no fix, as that flag never gets to the exchange. Set `workspace_id` in the federation profile and put the profile's name in `ANTHROPIC_PROFILE`.